During a review, a penetration tester asks whether he could forge his way past a client's gateway, either by declaring that his token needs no signature or by naming a different signer.

The client runs an adaptation of the Claude Tag Custom Gateway sample (GitHub repository anthropics/claude-tag-wif-gateway-sample), which validates the identity tokens that Anthropic attaches to requests. The sample accepts the ES256 signature algorithm only. It rejects `alg=none` and algorithm-confusion attempts before it looks up any key.

Signing keys are kept separately for each issuer, the party that signs a token. The gateway chooses keys by the token's `iss` claim, which must exactly equal one of the accepted issuers. A token that names any other issuer is turned away before key lookup, and a token is never checked against another issuer's keys.